A startup founder plans to compare several models during one workshop session and worries about the clock. If a single test run takes hours, he will never get through the comparison.

The τ-bench setup guide for Anthropic's Picking the Right Model workshop addresses this with the `airline` domain of tau2-bench, Sierra's open-source benchmark in which an agent helps a simulated user with things like reservations, flight changes and refunds. According to the guide, that domain is small enough to run a 20-task slice in roughly 5-10 minutes per model.

The guide gives this speed as the reason `airline` is a good stand-in eval for the sweep exercise. In the workshop, a sweep means running one evaluation across models and inference parameters (extended thinking, effort) to find the best quality-per-dollar and quality-per-second configuration for a task.